**Q: I manage a team that just added agents, and honestly I'm nervous about letting go. What steps does Anthropic take before trusting an agent with more?**

The article "Building effective human-agent teams" lists four practices at Anthropic. In the beginning, people review agent work manually to vet quality, provide feedback and design task verification checklists. They tell the agent to use a "verifier" agent, a second agent that checks its work, as part of the task. They build reflection into the cycle by asking agents to review their own misses so that work improves over time. Finally, they track which kinds of tasks each agent has earned autonomy on, and they expand scope per task type after repeated successes.